Someone who wants to examine how many tokens their skills, scheduled tasks, plugins and MCP connectors consume, and to optimize that consumption, can find a plugin for the job in the Claude marketplace. Its listing says it both audits and optimizes token usage across those four areas. The name it goes by is Token Efficiency Audit.